On Monday morning, Lucía, an events coordinator, wants to load this season's logo folder so that Claude's decks match it. The settings page where she used to manage her brand folders has vanished, and she wonders whether the app is broken.

Her company runs Claude Desktop on third-party (3P), and the missing page is **Settings > Design systems**. Design systems are brand and style templates that Claude follows for designs and slides. When an administrator sets `artifactsDesignSystemsEnabled` to `false` (a key that requires Claude Desktop 19.9903.0 or later), Claude Desktop hides that page. Users then can't add a design system, update one, remove one, or change their default.

Lucía needs to ask her administrator, since design systems are on only when the key isn't `false`, such as when it is unset. Her existing design systems weren't deleted by the change.